**Runbook for the person who accepts the BAA**

Use this when your organization on Claude Models on Google Cloud (Anthropic managed) has decided to enable HIPAA readiness and you will accept Anthropic's Business Associate Agreement (BAA) in the Claude Console.

**Days ahead**

1. Confirm that the organization's negotiated pricing with Anthropic is active. The **HIPAA compliance** card depends on it and can lag a day or more behind the date pricing takes effect.
2. If the card never shows up, or the organization doesn't meet the requirements, go to your Anthropic account representative or the Anthropic sales team.
3. Read the HIPAA Implementation Guide at `trust.anthropic.com/resources` for requirements, covered features, and questions to settle with that representative.
4. Check the feature eligibility table and what HIPAA readiness does not cover. The setting reaches the whole organization.

**Just before accepting**

5. Find out which email address was entered during account setup, because Anthropic sends the acceptance record there.
6. Decide whether a second person needs a copy. You may enter one more address, in the same domain as the setup address, and you must do so before accepting. Skip this step if the setup address uses a public email provider, since no second address is allowed then.
7. Pause for final approval. Once enabled, HIPAA readiness is permanent and beyond any administrator's power to disable.

**Right after accepting**

8. Check whether any workspace has a customer-managed encryption key. If one does, Anthropic might not email the record, so download the BAA from the card.